**Token chart reads higher than it should**

A token total computed from Claude API traces comes out too high when the query matches every OpenTelemetry span that has a usage attribute, since the same request's tokens can sit on multiple spans. The fix is a filter on span name. Keep summing `gen_ai.usage.input_tokens` and `gen_ai.usage.output_tokens`, but among API spans accept only model requests, compactions and outcome evaluations, which are named `anthropic.model_request`, `anthropic.compaction` and `anthropic.session.outcome_evaluation`.